**Spotting drifted skills and uncovered questions**

Two problems can push a Slack data agent away from governed data: a skill file (its markdown instructions) that has drifted, and a new class of questions the semantic layer does not cover. Anthropic's data team found that one of these is almost always the cause when a domain's share of queries through the governed layer falls. That share is the adoption metric for Claude Tag, which the team's August 13, 2026 article ranked as its most actionable number.